# Checklist: what you supply before the Linked billing refresh sample runs

Anthropic's Python sample for refreshing a Linked billing customer's access token is incomplete on purpose. Claude Platform OAuth is in beta and might not be suitable for production use. Work through these items when you adopt the code.

- [ ] **Your app ID.** Replace the placeholder `CLIENT_ID` (`clid_01ABc...`). It's sent as `client_id` in the JSON POST to `https://auth.claude.com/v1/oauth/token`, beside `grant_type: "refresh_token"` and the customer's `refresh_token`.
- [ ] **A client assertion.** This JWT authenticates your app. It travels as `client_assertion`, with `client_assertion_type` set to `urn:ietf:params:oauth:client-assertion-type:jwt-bearer`. Point `CLIENT_ASSERTION_FILE` at it:

```python
def client_assertion() -> str:
    return Path(os.environ["CLIENT_ASSERTION_FILE"]).read_text().strip()
```

- [ ] **Storage functions.** `load_tokens(connection_id)` and `save_tokens(connection_id, tokens)` raise `NotImplementedError` until you write them. Persist all six `ConnectionTokens` fields: `refresh_token`, `access_token`, `expires_at`, `refresh_expires_at`, `on_hold` (the refresh token might have been used) and `hold_reason` (`"lost"` or `"invalid_grant"`). Keep `field(repr=False)` on the two tokens so that they aren't printed.
- [ ] **Your store's exception type.** `OSError` is a stand-in in the loop that saves new tokens:

```python
for attempt in range(5):
    try:
        save_tokens(connection_id, tokens)
        return tokens.access_token, tokens.expires_at
    except OSError:  # your secret store's error type
        if attempt < 4:
            time.sleep(2**attempt)
```

- [ ] **A handler for failed writes.** After five failures, the sample raises `RefreshOnHoldError` with `new_tokens` filled in. Store those tokens, and don't refresh again to get fresh ones.
- [ ] **A shared lock, if you run several replicas.** The built-in `defaultdict(threading.Lock)`, keyed by connection ID, guards the stretch from load to final save within a single process only.